**Which event types can go into `initial_events` when I create a Managed Agents session, and is there a cap? I'd like to front-load a lot of context.**

Two types are allowed: `user.message` and `user.define_outcome`. The array, which holds the events that a Claude Managed Agents session processes at creation, takes up to 50 events. Background material can therefore travel as `user.message` events, as long as the whole list stays within 50.

Don't plan on `system.message`. A scheduled deployment has a field that is also named `initial_events` and accepts `system.message`, but a session's field does not. Instructions that define the agent's behavior can go in the agent's `system` prompt, which a session can override for itself with the `agent_with_overrides` form of the `agent` field.